**Who can read connector requests through the API**

Whether an organization can call `GET /v1/organizations/connector_requests/{directory_connector_id}` on the Claude API depends on what kind of organization it is. It has to be a Claude Enterprise organization, and HIPAA readiness must not be enabled on it. An organization on Claude Platform (Claude Console) does not qualify. These limits apply to the whole beta API that this endpoint is part of, which is called the Connectors API.